**A Claude Code refusal that lists permitted API providers**

At launch, before signing in, or on a session's next call to the API, Claude Code may refuse with a message whose first line names the providers the organization permits, such as:

```text
Your organization's managed settings allow Claude Code to use: Anthropic API, Amazon Bedrock.
```

Two situations lead here. Either the session's API provider is absent from the permitted set, or the session's endpoint is not pinned as that provider's entry demands. Both are enforced by the `allowedProviders` list in the organization's managed settings.